Diego's sign-in report ran fine on last week's data but crashed with a missing-key error when he pointed it at older history. The failing line reads how each person authenticated when signing in through Google, Apple or Microsoft.

He is reading `social_login_succeeded` activities from the Claude Compliance API feed (`GET /v1/compliance/activities`). On that activity, `auth_method` gives the method the user authenticated with. It is optional, takes `"social"`, `"unspecified"` or null, and may be absent on activities recorded before the field was introduced. The neighboring `mfa_method` field is also optional, and its value is `"not_used"`, `"unspecified"` or null.

In Python, Diego should read both fields in a way that tolerates absence:

```python
auth_method = activity.get("auth_method")  # "social", "unspecified" or None
mfa_method = activity.get("mfa_method")    # "not_used", "unspecified" or None
```